**Should I dedupe caught-up events by comparing their text?**

*After reconnecting to a Claude Managed Agents session in Rust, I read the history and drop agent messages whose text matches something already printed. It feels hacky. What's the proper key?*

Use the event ID. Record the ID of each event as you handle it, for example in a `std::collections::HashSet`. After you reopen the stream and read the history with `events.list(&session.id).auto_pager()`, where `events` is the beta resource `client.beta().sessions().events()`, skip any event whose ID is in your record and handle the rest.

The history includes events that you processed before the drop, so the skip step is what keeps them from being handled a second time. An ID check also applies to every kind of event, tool calls and confirmations included, whereas your text comparison covers messages only.